Getting Enterprise Frontier Safeguards (EFS), Anthropic's beta Zero Data Retention arrangement, follows one of three routes. On Amazon Bedrock, access comes through AWS. On Claude Models on Google Cloud (Google managed), it comes through the Anthropic account team. Otherwise it runs through the Programs page in the Claude Console. An organization whose page doesn't show **Enterprise Frontier Safeguards** applies first. Once Anthropic confirms that the organization is eligible, an Organization Admin accepts the terms from that page.